**I got `pause_turn` with a server tool call still unfinished, and my async job just completed. The Messages API accepts the late result with the paused response, so that's fine to do, isn't it?**

The API does accept it, but wait before sending it. When a response has a `server_tool_use` or `mcp_tool_use` block with no result and `stop_reason` is `pause_turn`, send the response back with no `user` message after it. Deliver the late result (the follow-up result for an async call reported as running) after the next response that isn't paused.

If you send the late result with the paused response, Claude, on a model that supports async tools, might treat it as text in the other tool's output, tell the user, and wait.